**Q: If I use Claude to moderate listings against our written content rules, Claude has to be the one that decides allow or reject each time, doesn't it?**

It doesn't have to. The Claude Cookbook recipe "Content policy enforcement with Claude" (August 2026, by Aravind Singirikonda) takes the final decision away from the model. It compiles the written content policy into deterministic JSON rules, which give the same result for the same input. It also extracts typed fields, meaning structured values with defined types, from the content, and that extraction covers both text and images. The verdicts then come from a rule engine that never calls a model. Those verdicts are auditable, since they are produced by explicit rules and not by a fresh model judgment.